A product team at a software company has been trying the new version of projects in Claude, which is in beta. Their administrator, Keiko, builds a monthly count of projects created from the file she downloads in Organization settings, and the team's newest projects never appear in it.

Claude Enterprise audit log exports don't include the new version of projects (beta). They also leave out changes to its setting, so the file won't show when that setting was changed.

For the projects themselves, Keiko should use the Compliance API activity feed. It records projects on the new version under the same events as classic projects, so a count built on the feed can look for the same events for both kinds of project.